A publisher launches a new imprint with its own cost code, `CC-4410`, and a claude.ai project for its editors. The developer who automates finance chores wants the project's Claude Enterprise spend to land under that code, and needs the order of steps for his script.

Project tags (beta, Claude Enterprise) handle this through the Admin API. A tag key is a reporting category such as `cost_code`, and a value is the code. Tagging a project takes four steps:

1. Look up the tag key, here `cost_code`.
2. Add `CC-4410` to the tag key's list of values if the key needs it. Some keys accept only values on their list.
3. Find the project's ID.
4. Set the tag on the project.

Reports then count the project's usage under `CC-4410`. Usage counts toward the value that the project had when the usage occurred.